The ai-inventory skill in Anthropic's ai-governance-legal plugin (claude-for-legal repository) dispatches on its argument, and its argument hint reads:

```
[list | add | edit <id> | classify <id> | show <id>]
```

With no argument or with `list`, it shows the inventory table of AI systems. `add` runs the Add interview. `edit <id>` shows the current record, asks what to change, updates one field, confirms and writes. `classify <id>` runs the EU AI Act classification walk-through on a record that already exists, and `show <id>` displays the full record.